Sofia maintains software for a regional bakery chain whose stock levels live in an inventory service built in-house years ago. She wants Claude to have tools for that service, but no outside vendor has ever heard of it, so nobody is going to publish a ready-made connector.

Model Context Protocol (MCP), the communication layer that provides Claude with context and tools, still applies. A developer can create their own MCP Server to wrap access to any service they need to integrate with. An MCP Server is an interface to a service, holding tool schemas and the functions that call the service. Sofia writes one around the inventory service, defining those tools herself since she is the author. Her application server then acts as the MCP Client, connecting to her MCP Server while it exchanges messages with Claude.